Initialization comes first in a Zoom Meeting SDK app on iOS, together with registering event handlers, and authentication of the SDK session or token follows. Only then does the app join or start a meeting or webinar, using credentials that fit the role. In the fourth and final step it handles in-meeting events along with network and media state updates. The partner-built Zoom plugin for Claude records this order under "Confirm Lifecycle Order" in its Meeting SDK iOS 5-Minute Preflight Runbook.